For a gateway that cannot yet be reached from the internet, the Claude Tag console allows the connection check to be skipped, and then nothing is checked. Skipping does not loosen the address rule: the console still takes only an https root URL that has neither a path nor a query string, such as the placeholder `https://gateway.example.com`. When the check does run, its requests go straight to that URL. In the Claude Tag gateway sample, this root URL is the gateway's audience.